Uploading a blank file over an unwanted one is the trick a developer at a sheet-music transposing service uses to wipe things from AWS buckets. He plans to do the same to a review response his team wrote.

That trick leaves the old content behind in a customer-owned Amazon S3 bucket for Enterprise Frontier Safeguards (beta). A replaced file stays as an earlier version, and so does a deleted or expired one. The earlier version lasts for the number of days in `ReviewExpiryDays`, the setup file's expiry setting for Safety Case files and the team's responses (default 2,555), or at most 3 days for a summary.

To remove the response at once, he deletes all of its versions, including any earlier ones that previous replacements left in the bucket.